# How to set up research connectors in Claude for Legal

A connector in Anthropic's Claude for Legal plugins is an MCP server that lets Claude read from your data and, where scoped, write to it. The project's README asks you to connect a research tool before you set up anything else.

**1. See what your plugin ships with.** Every plugin comes with legal research connectors already configured, and the set depends on practice area.

| Connector | Provides | Plugins | Access |
|---|---|---|---|
| CourtListener | Federal dockets and opinions | `legal-clinic`, `ip-legal`, `litigation-legal`, `law-student` | Public; optional API key |
| Trellis | State court dockets and motions | `litigation-legal` | Customer subscription |
| Descrybe | Case law research and summarization | `legal-clinic`, `ip-legal`, `law-student` | Customer subscription |
| Solve Intelligence | Patent drafting and prosecution | `corporate-legal`, `ip-legal` | Customer subscription |

**2. Supply credentials.** A connector marked "customer subscription" needs your own account and API key. Configure it in the plugin's `.mcp.json` file or with `claude mcp` in your Claude Code setup.

**3. Authorize once.** From then on, according to the README, Claude pulls from authoritative sources and verifies its citations against current databases instead of relying on training knowledge.

**4. Read the citation markings.** A citation that came through a research connector is tagged with its source. One drawn from model knowledge alone is flagged `[verify]`. If no research tool is connected at all, the reviewer note above the deliverable records that sources weren't verified, which tells you to check them.

**5. Add the general connectors.** All plugins use Slack (read channels, search, send messages and canvases) and Google Drive (read docs, sheets and slides; fetch by link).

Every output remains a draft for attorney review.